One line is all a Gradle project adds to get Java access to the Claude API. Where Maven spreads the group, artifact and version over separate XML elements, Gradle joins them with colons inside a quoted string. For version `3.24.0` of the Anthropic Java SDK, whose artifact is `anthropic-java` in the group `com.anthropic`, the resulting declaration reads:

```groovy
implementation("com.anthropic:anthropic-java:3.24.0")
```